In the Claude model lineup, Claude Sonnet 5.6 is matched to well-scoped workloads in coding, agents, and enterprise use that need both speed and capability. Example use cases are bug fixes, targeted code generation, data analysis, content creation, visual understanding, and agentic tool use. It is a suggested starting point on Claude Platform, and tests with the application's actual prompts and data show whether to stay with it or change models.